Product/Service Analysis is the second part of the five-part framework used by the `/competitive-analysis` slash command in the research-agent demo (Anthropic's anthropics/claude-agent-sdk-demos repository). It lists four topics for the company or product being studied: key features and capabilities, the technology stack, pricing strategy and tiers, and user experience and reviews. The technology stack is the only one with a condition attached, written as "Technology stack (if relevant)".